# Decision Guide: Reading Session Status During Managed Agents Workflow Runs

Claude Managed Agents can execute a workflow run, meaning a program written by the agent that the server runs in the background across many session threads. Workflow runs are in beta (header `managed-agents-2026-04-01`) on the Claude API, Claude Platform on AWS, and Claude Models on Google Cloud (Anthropic managed). Use these cases to choose what your client does next.

**The session is `running`, yet no thread is working.** This is expected while a run is running. Keep reading events.

**The session is idle with `requires_action`.** Nothing is working, and a thread needs a response from your client. Answer what it is waiting for.

**The session is idle with `budget_reached`.** A run may be paused and still open, because pausing a run lets the session leave `running`. Treat the work as incomplete until that run ends.

**The session went idle after your interrupt.** Leave that idle out of the completion check. The only `session.status_idle` that counts is one following your next `user.message` or `user.define_outcome`.

**The session is idle with `retries_exhausted`.** The agent's turn hit an error that either outlasted its retries or was not retryable, such as a billing failure. A run could still be in progress. What follows depends on the session's next move:

| What happens next | What it means | Your action |
| --- | --- | --- |
| The session goes `running` again | A run ended with its result unread, so the server began a turn without input | Wait for the next idle |
| The session stays idle | The error needs attention | Read the earlier `session.error` and fix the cause, then send a `user.message` or read each run's `result` yourself |